**Can I remove an org admin through the Claude Admin API? I tried in our Console organization and got a 400.**

In a Claude Console organization, removing an admin through the Admin API is possible, provided that you use the right credential for it. There is an exception: in a few organizations, the removal request returns a 400 error with any credential. If yours is one of them, switching credentials won't change the response.

Build your offboarding script to check the result of this call explicitly. A failed removal leaves the admin's access in place, so treat the 400 as unfinished work. All of this applies to Console organizations. Claude Enterprise organizations can't remove admins through the Admin API and do it in claude.ai organization settings.